An autoscaled fleet can start a Claude Code self-hosted runner that polls for cloud sessions and never receives one. To let such a runner scale itself down, give it a number of minutes after which it exits if no work has ever been assigned: that setting is `--exit-if-unused-min`. It is off at its default of `0`. The variable form is in milliseconds, so ten minutes is written as below. Self-hosted environments are a public beta available to Team and Enterprise plans.

```bash
export SELF_HOSTED_RUNNER_IDLE_SHUTDOWN_MS=600000
```